Real documents should allow better summarization results than the ones recorded in the Claude Cookbook, according to its summarization guide of August 7, 2024, because real data reveals more about the specific problem set. The 66% pass rate that Claude 3.5 Sonnet reached in the guide's Promptfoo evaluation came from two kinds of stand-in material: text that Claude generated and text from the SEC government website. The guide's term for this material is notional data.